**Top-level `cache_control` in a multi-turn Claude API conversation**

Setting `"cache_control": {"type": "ephemeral"}` at the top level of a request asks the Claude API to place a prompt cache breakpoint at the end of the message history. A conversation can pair it with an explicit breakpoint at the end of the system prompt, for two in total. In this Python fragment, `cached` is a helper of your own that marks the system text block as a breakpoint.

```python
request = {
    "system": [cached({"type": "text", "text": system})],
    "messages": messages,
    "cache_control": {"type": "ephemeral"},
}
```